CloudFormation setups call for Anthropic's involvement when IAM role access breaks on an Enterprise Frontier Safeguards (EFS, beta) customer-owned Amazon S3 bucket. If something has removed Anthropic's access, three actions are off limits: deleting the stack, updating the stack, and creating a second stack for the same bucket. The step to take in their place is to get in touch with your Anthropic account team at once.